**Value in the body but no header: a rejected MCP request**

A tool call that places `"region": "us-west1"` in its arguments but sends no `Mcp-Param-Region` header comes from a non-conforming client if the tool's schema annotates `region` with `"x-mcp-header": "Region"`. A Model Context Protocol (MCP) server MUST refuse such a request. The conforming behavior on Streamable HTTP in protocol version 2026-07-28 is that the client MUST send `Mcp-Param-{Name}` whenever it supplies a value, and the server MUST check the header against the body. These duties apply to parameters carrying the `x-mcp-header` annotation.